One-off agents and event-driven agents should not be put on a schedule merely to give a build an ending. That instruction appears in the CLAUDE.md file of the anthropics/launch-your-agent repository. The test it sets is whether the founder's use case actually recurs. If it does, the `launch-your-agent` Claude Code skill closes Phase 4 with a Claude Managed Agents scheduled deployment, which runs the agent using cron and a timezone.